Three kinds of data can land in a platform's Cloud Storage bucket under Enterprise Frontier Safeguards (EFS), in beta for Claude models on Google Cloud (Google managed). Encrypted copies of prompts and responses are called records. Prompts and responses that were flagged also appear as readable text copies, and Safety Cases are the third kind. The platform gets this set, and the ability to review possible misuse, by leaving one line in the `anthropic_cms` module of its `main.tf`:

```hcl
contents = "records_transcripts_cases"
```